Before a Rust project describes tool inputs as structs with `Tool::for_type`, or deserializes Claude's reply into a struct with `parse()`, it sets up its dependencies. The examples for both tasks in the beta Anthropic Rust SDK use an identical install line. In it, `serde/derive` enables serde's derive feature, and `anthropic/schemars` turns on the SDK's own `schemars` Cargo feature.

```bash
cargo add anthropic schemars serde --features anthropic/schemars,serde/derive
```